**Q: I'm new to Zoom RTMS. When I open the media connection for transcripts, which settings control the language?**

Two fields in the transcript media handshake do this. The RTMS data types reference in the Zoom plugin's rtms skill, part of Anthropic's knowledge-work-plugins repository, says transcript media handshakes now use `src_language` and `enable_lid`.

`src_language` is the fixed transcription language you request. `enable_lid` is a boolean that turns Language Identification on or off.

They work as a pair. When `enable_lid` is `true` or left out, RTMS can change languages by itself while transcribing. When it is `false`, RTMS holds to whatever `src_language` names.